Carrying the picture itself inside the request body is one way to show Claude an image. With the Anthropic Python SDK, the program holds the encoded string in a variable, states its format, and passes both to `client.messages.create` ahead of the question. The example targets `claude-opus-5-6`:

```python
import anthropic

png_data = "iVBORw0KGgoAAAANSUhEUgAAAAEAAAABCAIAAACQd1PeAAAADElEQVR4nGP4z8AAAAMBAQDJ/pLvAAAAAElFTkSuQmCC"
image_block = {
    "type": "image",
    "source": {"type": "base64", "media_type": "image/png", "data": png_data},
}

client = anthropic.Anthropic()
message = client.messages.create(
    model="claude-opus-5-6",
    max_tokens=1024,
    messages=[{"role": "user", "content": [image_block, {"type": "text", "text": "Describe this image."}]}],
)
print(message)
```

The format goes in `media_type` and the string in `data`, which together complete a `base64` source.